**Setting Up the ICD-10-CM Coding Skill for Evaluation**

Payers and providers are the intended audience of the ICD-10-CM Coding Skill, which turns clinical notes into diagnosis codes for a claim. It arrives as part of the Claude for Healthcare plugin from the anthropics/healthcare GitHub repository.

1. **Read the plugin's conditions first.** Claude for Healthcare is experimental and is provided as-is for evaluation against test/sandbox systems. It is not validated for clinical use, it is not a medical device, and it should not drive patient-care or coverage decisions without qualified human review.

2. **Install the plugin.** Add the marketplace, then install from it, in this order:

```
/plugin marketplace add anthropics/healthcare
/plugin install healthcare@healthcare
```

3. **Rely on the bundled connector for lookups.** The plugin includes the ICD-10 Codes connector, which gives the skill its lookup tools out of the box. Those tools are `search_codes`, `lookup_code` and `validate_code`, and all code lookup passes through them. The skill itself requests no shell access and no network access.

4. **Expect a stop if the connector is missing.** When the ICD-10 Codes connector is unavailable, the skill halts and asks for it instead of producing codes from memory. The skill's README gives the reason: "unverified recall is the main source of stale-code-set errors." If the skill asks for the connector, make it available so that coding can proceed.